A Transcript, in the Enterprise Frontier Safeguards (EFS) beta, is a readable copy of a prompt and its response. It is meant for the customer's team to read. Transcripts are one of three data categories that can go into a bucket in the customer's own cloud account, next to Sealed Safety Data and Safety Correspondence.